States and events are what a client application follows to track a dynamic workflow run in Claude Managed Agents. With dynamic workflows, a beta feature, an agent handles a large task by writing a script that starts many agents and combines their results. A self-hosted Claude Managed Agents server executes that script in the background as a workflow run. By default, one run can start 1,000 agents and can last about a day, and the client can follow its states and events.